Auto mode in Claude Code places a review step before risky actions: a separate model checks higher-risk actions before they run. Anthropic studied it with 1,053 paid testers in a test environment, where dangerous commands were injected. The people caught 13.6% of those injected commands, and auto mode blocked 89% of the same commands. Anthropic cautions that auto mode reduces risk but doesn't eliminate it.